`endpoint_url` is the required body parameter of the Claude API's `POST /v1/organizations/telemetry_destinations` that holds the base URL of your collector's OTLP/HTTP endpoint. The scheme has to be `https`, and the host has to be a hostname, since an IP address is not accepted. A port is optional, but 443 is the only one allowed. The URL cannot include a query string, a fragment, or a username and password, and its length is capped at 2,048 characters.

```json
{ "endpoint_url": "https://gateway.example.com" }
```